A finance analyst hears that only he can use his own drive through Claude in Slack. He concludes that if he asks for a summary of one of his spreadsheets in the department channel, only he will see the answer.

That conclusion is wrong. Anthropic's September 24, 2026 changelog entry on Claude Tag (beta) makes two separate statements. Nobody else can use a person's own connectors, such as a calendar, a drive, or CRM accounts. At the same time, "Anything Claude posts is visible to everyone in the channel." The limit applies to who can use the connector, while the posted result is open to all channel members. If the analyst wants to see the summary first, he can choose to review each response before it posts.